**Q: New to this. I'm copying an Admin API call out of our SDK code into a shell script with curl. Can I send the version header once, on the first call?**

It belongs on every request. When you call Anthropic's Admin API (`https://api.anthropic.com/v1/organizations/*`) with curl, each call needs an `anthropic-version` header alongside your credential, for example `2026-10-21`:

```bash
curl https://api.anthropic.com/v1/organizations/me \
  -H "authorization: Bearer $ANTHROPIC_AUTH_TOKEN" \
  -H "anthropic-version: 2026-10-21"
```

That example uses an `org:admin` OAuth token. An Admin API key (`sk-ant-admin...`) can go in `x-api-key` or `authorization: Bearer`. The version value affects what your script parses: on `2026-10-21`, API key responses have `scope` in place of `workspace_id`, for instance.